**Exercise: sorting seven data-sharing cases**

The lesson "Decide what data you can share with AI", part of Claude Academy's beta course AI Fluency for Scientists, has learners sort seven cards. The exercise fixes one assumption: the institution has approved an AI tool for unpublished research, but not for patient data.

Each card goes into one of four bins: **share it**, **change it first**, **ask first** or **don't share it**.

The cards are:

1. Unpublished data that a collaborator emailed to you.
2. A screenshot of an error message, with patient sample IDs visible in the background.
3. Your lab's own results from a mouse cell line, with no outside agreements.
4. Human genomic data held under a controlled-access agreement.
5. A rare disease study table in which names are removed but ages and dates remain.
6. A result that your lab may want to patent.
7. A script containing a password or API key.

To place a card, put three questions to it:

- Whose data is it?
- Could the data identify a person?
- Does your agreement with this tool cover this data?

The same three questions apply before sharing anything with an AI tool such as Claude, well beyond these seven cards.

The course has its own sort, but presents it as one view and not as a rule. Your institution's policy and your agreements decide. If you placed a card in a more cautious bin than the course did, that is fine.